Sellers on a used-camera marketplace want to see what rival shops charge today. The developer's agent was defined with its internet tools off, so it has no means of reading a current price.

A Claude Managed Agents job that depends on live web data needs both built-in web tools, `web_search` and `web_fetch`, set to `enabled: true` on the agent. In the Python SDK, that happens in the toolset entry of the agent's `tools` list:

```python
{
    "type": "agent_toolset_20260401",
    "default_config": {"permission_policy": {"type": "auto"}},
    "configs": [
        {"name": "web_fetch", "enabled": True},
        {"name": "web_search", "enabled": True},
    ],
}
```

That is half of the setup. The session's environment has a networking mode, and under `limited` networking these tools reach only the hosts named in `allowed_hosts`. The rival shops' sites have to be listed there, and each listed host becomes reachable from the sandbox as well.